**Q: Does `/analyze-option-vol` go straight from the vol surface to pricing? I figured it skips checking which options exist.**

It does check, in a step that sits between the two. After generating the volatility surface, and before pricing anything, the `/analyze-option-vol` command in the LSEG Financial Analytics Plugin calls `option_template_list` for the underlying. This third step of the workflow, titled "Discover Option Templates", identifies the option types, expiries and strikes that are available for that asset. Only afterwards does the command move to step four, where it calls `option_value` with the underlying, strike and expiry to price the option.